**The 10-minute check on non-streaming calls in Python**

A non-streaming request to the Claude API that is expected to run past roughly 10 minutes triggers an error from the Anthropic Python SDK. The check is switched off when the call streams (`stream=True`) or when `timeout` has been overridden at the client level or the request level. With neither in place, the exception raised is a `ValueError`. The client below overrides the timeout with 1,200 seconds.

```python
from anthropic import Anthropic

client = Anthropic(timeout=1200.0)
```